A payroll company's release checklist asks whether each dependency is in beta. Its desktop data-entry bot runs on Claude Sonnet 4.6, and the developer filling in the form is unsure what to write.

The bot relies on the computer use tool, the Messages API feature that lets Claude see screenshots and drive a mouse and keyboard. With Claude Sonnet 4.6, the answer is beta. Five models have beta status for this tool: Claude Opus 4.7, Claude Opus 4.6, Claude Opus 4.5, Claude Sonnet 4.6 and Claude Haiku 4.5.

That five-model beta group holds on the Claude API, Claude Models on Google Cloud (Anthropic managed and Google managed), Microsoft Foundry hosted on Anthropic, Amazon Bedrock (bedrock-runtime), and Claude Platform on AWS. The developer should record the required beta header too: `computer-use-2025-11-24` for the three Opus models and Sonnet 4.6, `computer-use-2025-01-24` for Haiku 4.5.